Getting a person to approve a browserless device on Zoom can be done in two ways. In one, the app shows the `user_code` and the person enters it by hand at `verification_uri`. In the other, the person opens `verification_uri_complete`, which already has the code filled in. Either way, signing in and allowing the app comes next. The Zoom plugin's zoom-oauth skill (anthropics/knowledge-work-plugins) describes this as the user authorization step of the device flow.